A customer-support platform gets a complaint that yesterday's refund helper took too long. The developer connects to the helper's live feed and sees nothing from yesterday, but needs a timeline of everything it did.

A live stream is the wrong tool here, because a session thread's stream in Claude Managed Agents (beta) doesn't replay earlier events. A session thread is where one agent of a multiagent session works, and listing its events returns the complete history.

The Python SDK call takes the thread ID and the session ID:

```python
for event in client.beta.sessions.threads.events.list(
    thread.id,
    session_id=session.id,
):
    print(f"[{event.type}] {event.processed_at}")
```

Each printed line pairs the event's `type` with its `processed_at` value, which gives the developer a timeline of the refund helper's activity. To find the right thread first, `client.beta.sessions.threads.list(session.id)` returns the session's threads with their agents.